**Comparing the three proposal-writing components in Automations.app's Proposal & eSign Proposals plugin**

Automations.app's Proposal & eSign Proposals plugin, listed in the Claude marketplace, includes six components. Three of them write proposals, and they differ in the services that they cover according to the listing.

| Component | What the listing says it writes | Services named |
|---|---|---|
| `creative-and-digital-proposals` | Client proposals | Design, UX, web builds, IT, cybersecurity, CRM, software and other digital services |
| `events-and-field-services-proposals` | Proposals | Event, photography, catering, construction, field services, facilities and logistics |
| `marketing-proposals` | Marketing proposals | Paid ads, SEO, CRO, social, PR, email, copywriting and content programs |

Some placements are hard to guess from the component names alone. Photography appears under `events-and-field-services-proposals`, next to catering and construction, and not under the creative component. Copywriting is listed under `marketing-proposals`, alongside email and content programs. Cybersecurity, IT and CRM work belong to `creative-and-digital-proposals`, together with design and web builds.

The three lists also end differently. The creative and digital list is open-ended, closing with "other digital services". The events and field services list names seven areas and ends with logistics. The marketing list names eight and ends with content programs.

The remaining three of the plugin's six components are not tied to a type of service. They are `contracts-and-client-documents`, `esign-proposals-and-documents` and `pricing-and-proposal-options`.